**Making your guidelines the authority for a brand skill**

Claude has general knowledge of branding, but a brand skill (a reusable command such as /on-brand) should rest on your company's own rules. In Claude Cowork, two signals used together make your documents the reference that counts. One is in the wording: refer to the brand docs as being "in this folder." The other is in the chat bar, where the folder holding those docs is attached as a folder chip.